**How do I keep prompt cache hits steady in a long chat that uses a fixed thinking budget?**

Pick one `budget_tokens` value and hold it for the whole conversation. In extended thinking, changing the budget makes cached messages miss, and it can make cached tools and system prompts miss as well.

A three-request conversation on Claude Sonnet 4.6, with a cache breakpoint in the first message, shows the effect. The opening request used a 4,000 budget and wrote 1,370 tokens to the cache. The second kept 4,000, read all 1,370, and wrote nothing. The third moved to 8,000, read zero tokens, and wrote the same 1,370 again. Extended thinking is deprecated on Claude Sonnet 4.6, where adaptive thinking is available.